**Q: I've got a handful of `/loop` tasks going in Claude Code and I suspect one is eating far more tokens than the rest. How can I tell which?**

Run this command and look at the Loops breakdown:

```
/usage
```

Claude Code 2.1.243 (August 25, 2026) added that breakdown so that runaway or chatty `/loop` tasks are easy to spot. For each loop, meaning each task started with `/loop`, it shows four things: the run count, the total tokens, the tokens per run, and the last run. Compare the totals to find the heaviest loop. Then use the run count and tokens per run to see whether it runs too often or uses a lot each time.